Get Skill Usage (`GET /v1/organizations/analytics/skills`) is a beta analytics endpoint that returns per-skill usage metrics for an organization. It is available to organizations on a Claude Enterprise plan, and it requires an API key with the `read:analytics` scope. This curl command calls it, sending the key as a bearer token along with the `anthropic-version` header:

```bash
curl https://api.anthropic.com/v1/organizations/analytics/skills \
    -H 'anthropic-version: 2026-10-21' \
    -H "Authorization: Bearer $ANTHROPIC_API_KEY"
```